Before writing extra HTML for a hillclimb eval in the Claude API skill, check whether it is needed. Does a guide require the page? Has the user requested content missing from the builder's output, as a dashboard, a chart or an on-page diff is missing from the lite report? If neither applies, nothing more is built. If one applies, a viewer the user already prefers can do the job. Otherwise a hand-built page supplies just the requested part and points to `report.html` for everything else.